A company that has signed a Business Associate Agreement (BAA) with Anthropic isn't shut out of the beta Enterprise Frontier Safeguards on Claude Models on Google Cloud (Anthropic managed) for that reason alone, even though a BAA excludes the feature on two other platforms. What does block access is an organization setting: any organization with HIPAA readiness switched on can't get Enterprise Frontier Safeguards.